Leaving the tool loop on the Claude API does not always mean that Claude has delivered its final answer. The model may have stopped for a different reason, and the application should deal with that case. An application running client-executed tools continues only while the response's `stop_reason` is `"tool_use"`. Every other value is an exit, among them `"max_tokens"`, `"refusal"`, `"stop_sequence"` and `"end_turn"`.